Midway through selling a food distributor, a deal team lead gets a call from a bidder who says the second-round instructions never arrived. Nobody on the team can say for certain which buyers were sent which letter, or on what day.

The process-letter skill advises a habit that answers this question. The skill sits in the Investment Banking plugin of Anthropic's anthropics/financial-services repository and drafts process letters, the correspondence that tells buyers how to bid in a sell-side M&A process. Its note reads: "Keep a log of who received each letter and when — this becomes the process tracker". The log records the recipient and the timing for each letter. The skill covers four letter types: the initial process letter, instructions for first-round indications of interest, the second round or final bid letter, and the management meeting invitation.